Players in San Francisco ask a tennis-partner app which public courts have lights, and the replies describe courts in other states. The app already knows each player's home city from sign-up.

Claude's web search tool in the Messages API takes a `user_location` object that localizes results. Its `type` must be `approximate`, and it needs at least one of `city`, `region`, `country` or `timezone`. For a request to `claude-opus-5-6`, the tool entry becomes:

```json
{
  "type": "web_search_20250305",
  "name": "web_search",
  "user_location": {
    "type": "approximate",
    "city": "San Francisco",
    "region": "California",
    "country": "US",
    "timezone": "America/Los_Angeles"
  }
}
```

Two fields have fixed formats. `country` is a two-letter ISO 3166-1 alpha-2 code, and an unsupported code gets a 400 error. `timezone` is an IANA time zone ID. A player who gave only a city can be served with `type` and `city` alone.